**Federated agent access** is the admin console page where an organization connects Claude Tag to its own systems, so that Claude can prove its identity with a short-lived signed token instead of a credential stored in Claude. The page is listed under **Claude Tag** in the console's left navigation. Not every organization has it: the entry is missing when an organization's compliance configuration excludes federated agent access.